A support desk product lets Claude read tickets in a desktop client, and tickets are written by strangers. Its developer asks whether anything on Anthropic's side watches the screen captures for text that tries to give Claude orders.

Something does. Such text is a prompt injection, and the computer use tool comes with classifiers that look for it. They automatically scan what the tool returns, screenshots included. When they flag a potential injection, they steer the model, for example Claude Opus 5.6, to check whether the instruction really came from you before acting on it. The scanning applies whenever the tool is used, as with `{"type": "computer_toolset_20260801"}` in `tools`. It adds a layer on top of the training Anthropic gives the model to resist injections, and precautions such as a minimal-privilege container still matter.